**Why would "alignment" matter for a customer support bot like ASAPP's GenerativeAgent?**

It matters because businesses tell the agent what to do. ASAPP allows companies to instruct GenerativeAgent, its Claude-powered customer service product, on how to help solve customer problems, so the product depends on a model that sticks to those instructions. Anthropic's case study on ASAPP said Claude makes the task easier in two ways. It follows instructions from business users, and it engages customers naturally with clarifying questions when GenerativeAgent needs more information. Alignment here refers to adhering to defined parameters instead of ignoring instructions or making problematic assumptions. The case study describes this behavior without naming a Claude model version.